**I'm new to this setup. With the remote Microsoft 365 connector, does Claude Desktop talk to Microsoft Graph directly from the laptop?**

It doesn't. Two pieces share the work. Claude Desktop on 3P authenticates with an app registration that your organization creates in its own Microsoft Entra tenant. Anthropic's hosted Microsoft 365 connector service then performs the Microsoft Graph calls, which reach Outlook, OneDrive, SharePoint, and Teams data, on behalf of the signed-in user.

Since the service calls `graph.microsoft.com` from Anthropic's infrastructure, user devices need no egress to Graph. They do need outbound HTTPS to `login.microsoftonline.com` and the connector service host, `microsoft365.mcp.claude.com` by default, on top of the base egress hosts. If you want all Microsoft 365 traffic kept between the device and Microsoft, use the local connector instead.